**Reading rate-limit errors on a workflow run's threads**

A workflow run in Claude Managed Agents (beta, header `managed-agents-2026-04-01`) executes an agent-written program whose agents work in session threads. Runs count toward rate limits that the organization already has, and two different limits can surface as a `session.error` on a thread's own stream.

*Why would a run's thread be rate limited?* Its model requests count toward your Messages API rate limits for the model that the thread uses, together with everything else you send to that model. Leave headroom for the run, or request higher limits.

*What does the error look like?* A rate-limited request produces the type `model_rate_limited_error`, and an overloaded model produces `model_overloaded_error`. Check `retry_status.type` next:

| `retry_status.type` | Meaning |
| --- | --- |
| `retrying` | The server is trying the request again, and the thread is still at work. |
| `exhausted` | The thread has failed. |

*Does an exhausted thread end the run?* That depends on the workflow. If it lets the failure end the run, the result is `program_error`, which says nothing about the reason. The failed threads' events hold the explanation.

*What is the second limit?* The server caps how much all of an organization's sessions do per minute. A thread that hits the cap stops, and the message of its `session.error` names a rate limit. Let a minute pass, then ask the agent to continue. Sessions with async tools behave differently: the server retries a tool call that meets this limit.